# Credentials and commercial rates in Claude for Manufacturing: a comparison

Claude for Manufacturing, a reference plugin in Anthropic's `anthropics/claude-plugins-official` repository, handles two kinds of sensitive input in different ways. Its `onboarding` skill sets both rules in the config profile contract, the file that defines how a plant's setup is stored.

| | Credential, API key or client secret | Commercial rate (labor, burden, margin rules, downtime cost per hour) |
|---|---|---|
| Asked for in conversation? | It is never accepted there. | It is asked about directly during onboarding. |
| Where it belongs | It goes into connector settings on the plugin side. | It goes into an `MFG_*` environment variable or the `## Plant rates` file. |
| Repeated back? | No part of it is ever repeated. | It is shown once, in the step 10 approval draft, and nowhere else in the conversation. |

A pasted secret calls for a plain statement that it should be rotated. The contract has Claude refer to it as "the token you pasted," and the string itself stays out of the reply, even inside the rotation instruction.

A rate typed to a skill other than the onboarding step 10 is not used for that run and is not repeated. The skill offers the step 10 update instead. Both rules on typed rates come from "Never repeat what was typed" in `shared/secret-config.md`.

Once stored, rates appear on the setup summary and the config profile page by state, never by value. Typical lines read "Labor rate: confirmed, given by Pat Doyle on 2026-10-02", "Burden rate: set in environment" and "Downtime cost per hour: not set". The exception is a placeholder, an assumed rate the plant has not confirmed. It may show its value because it is not the plant's number.